**Beta header handling for `client.beta.agents` and `client.beta.sessions`**

Calls under `client.beta.agents.*` and `client.beta.sessions.*` carry the Claude Managed Agents beta header, `managed-agents-2026-04-01`, because the SDK attaches it automatically. Multiagent sessions, where a coordinator agent delegates to subagents, need no additional header. This Python SDK call creates a coordinator and passes no header argument:

```python
agent = client.beta.agents.create(
    name="Research assistant",
    model="claude-opus-5-6",
    system="Delegate independent sub-questions to copies of yourself. When a request needs dozens of sources read, start a workflow run.",
    multiagent={"type": "multiagent_20261001",
                "subagents": {"type": "enabled", "predefined_agents": [{"type": "self"}]},
                "workflows": {"type": "enabled"}},
)
```